**Leaf versions over the life of a log**

A leaf version is the schema under which the Access Transparency transparency log (beta, Claude Compliance API) writes an event's entry. After an organization's log starts writing a version, every new leaf uses it until the log starts on the next version. This holds even for an event that has none of the version's optional fields: a log writing `0x02` uses `0x02` for an event without `user_profile_id`. Written leaves never change and never re-hash, so each keeps its version for good, and a single log can hold leaves of more than one version.